The Claude Code Migration Kit requires a "judge" to be in place before Step 1, under the rule "No judge, no exit condition." An existing test suite serves as the judge if it hits the public surface or already lives in a third language, and it is carried into Step 6, where behavior is matched. When the tests import internals that die with the old language, the user runs `prompts/00b-judge-setup.md` to build a portable parity harness. That harness must be validated against the original code and against deliberately broken code before any translation.